**I kept my existing eval harness for our Claude app, and its output doesn't look like the rows the claude-api skill's report expects. Where are the fields defined, and can I just write an adapter?**

The field reference is `shared/evals/report/SCHEMA.md` inside the claude-api skill. Check it whenever your results land in a different shape from the one the report builders read. Whether you can write a custom adapter depends on which builder you have. Adapters are a feature of the full viewer, `build-report.mjs`, only. That builder isn't extracted with the skill, so it is usually absent. The builder that is always present, `build-report-lite.mjs`, doesn't offer custom adapters, so with it your results need to follow the fields in that schema.